**`allowModsToOverrideDenyRules`**

`allowModsToOverrideDenyRules` is an option of the sec-default mod in Claude Code. An organization sets it in managed settings, under the plugin's own options, when it wants the plugins its people install to override deny rules and everything else that sec-default holds with them. Only the literal `true` counts.

```json
{
  "pluginConfigs": {
    "cc-plugin-sec-default@builtin": {
      "options": { "allowModsToOverrideDenyRules": true }
    }
  }
}
```